A review committee at a logistics company expects risk assessments laid out a familiar way, with the same headings and the same phrasing of risks each time. The privacy analyst who prepares them has no blank template, only finished examples.

A finished example is what the privacy-legal plugin in Anthropic's claude-for-legal repository asks for. During the cold-start interview, the analyst shares one reference privacy impact assessment (PIA). The cold-start-interview skill tells Claude to extract that document's structure as a template, looking at three things: the section headings, the depth of analysis, and the format of risk statements.

That extracted structure becomes the default output format for the pia-generation skill, so later PIA drafts start from the layout the committee knows. The interview writes what it learns to the practice profile that the plugin's other skills read:

```
~/.claude/plugins/config/claude-for-legal/privacy-legal/CLAUDE.md
```